SEP-2577 is a Final, Standards Track proposal for the Model Context Protocol (MCP), created on 2026-04-14. It scheduled the deprecation of three core protocol features: Roots (`roots/list`, `notifications/roots/list_changed`), Sampling (`sampling/createMessage`) and Logging (`logging/setLevel`, `notifications/message`). The deprecation was set to begin with the next MCP specification release, which the proposal planned for June 2026. As a finalized proposal, it records the design as accepted, and the current MCP specification and its changelog hold the authoritative requirements.